**Getting back to a conversation just moved to the background in Claude Code**

Returning to a conversation sent to the background with `←` became a single keypress in Claude Code v2.1.218. A notice reading `Your conversation moved to the background` appeared over the session list in agent view (research preview). Leaving for the shell still took `Ctrl+C` pressed twice. When reopening failed, Claude Code quit and supplied a `claude --resume` command for that conversation. The key that went back was `Esc`, pressed at the root of agent view, which had previously dropped to the shell.